**Daily buckets: how long a range, and how many tags?**

*I'm designing a daily rollup in the Usage and Cost Analytics API, grouped by project plus a few project tags. What are my ceilings?*

With `time_bucket_width` set to `1d` or left unset, `group_by[]` can hold up to 5 project tags. The longest range depends on what else you group by:

- No other dimension: 31 days.
- One or more other dimensions, such as `model`: 3 days.

Every dimension counts as "other" except `claude_project_id`, project tags, `cost_type`, and `token_type`. Grouping by project, three tags, and `cost_type` therefore keeps the 31 days, and adding `model` cuts it to 3. A request over a limit returns a `400` error. These groupings are in beta under the header `analytics-usage-cost-2026-08-24`.